An independent consultant, Farid, has written a tutorial notebook and is thinking of donating it to the Claude Cookbooks. Before he submits it, he wants to know the terms under which his work would be shared, and whether he could attach terms of his own choosing.

The contributing guide of the anthropics/claude-cookbooks repository settles this in one sentence: "By contributing, you agree that your contributions will be licensed under the same license as the project (MIT License)."

Two things follow for Farid. The Claude Cookbooks project is under the MIT License, and the act of contributing counts as his agreement that his notebook will carry that same license. If he goes ahead with a pull request, his tutorial will be licensed under MIT like the rest of the project, so he should be comfortable with that before he submits.